**New to Claude Code on Windows. I have Git Bash installed, but it isn't on my PATH. How do I tell Claude Code where it lives?**

Point the environment variable `CLAUDE_CODE_GIT_BASH_PATH` at the Git Bash executable, `bash.exe`. The variable applies on Windows only and is meant for your case, where Git Bash is present but missing from PATH. In PowerShell, substituting your real location:

```powershell
$env:CLAUDE_CODE_GIT_BASH_PATH = "C:\path\to\bash.exe"
claude
```

Claude Code checks the value before using it. When the path doesn't exist, or the file name is something other than `bash.exe`, `sh.exe`, `bash` or `sh`, the variable is disregarded and Claude Code auto-detects Git Bash as though you had never set it. It logs a warning in that case, which you can see by running with `--debug`. Versions before v2.1.219 handled bad paths differently.